For a language school's homework helper, Mateus separates sample sentences from their corrections using rows of dashes and capital letters. With four samples in the Claude prompt, the layout has become a jumble that even he misreads.

XML tags are the recommended way to structure examples in a prompt for Claude. An XML tag is a named marker in angle brackets that opens and closes around a piece of text. The example input goes inside `<sample_input>` and the example answer goes inside `<ideal_output>`. Mateus replaces his dashes so that each pair has a clear shape:

```
<sample_input>
She go to school every day.
</sample_input>
<ideal_output>
She goes to school every day.
</ideal_output>
```

He repeats that structure for each of the four samples.